**Exercises with solutions: conversation history in the Claude Messages API**

Each exercise concerns the `messages` list, the ordered role-and-content entries sent with a request from the Anthropic Python SDK.

**1.** A program shortens a long history by deleting its oldest entry. The list now starts with an `assistant` message. Is it valid?

*Solution.* It isn't. The API requires the first message to have the role `user`, so the program has to trim until a `user` entry leads.

**2.** A call raises an exception after the user's entry was appended. The user types again, and the list now ends with two `user` entries. Must the code merge them?

*Solution.* No merging is needed. Consecutive messages of one role are permitted, and the API combines them into one turn.

**3.** An operator wants to add an instruction ten turns in, using a message with `role: "system"`. What are the conditions?

*Solution.* The model must be one that supports mid-conversation system messages. A beta header is not part of the requirement.

**4.** After "My name is Alice.", this function is called with "What's my name?". Which step of the multi-turn pattern is missing?

```python
def send(user_message):
    messages.append({"role": "user", "content": user_message})
    response = client.messages.create(
        model="claude-opus-5-6",
        max_tokens=16000,
        system="You are a helpful assistant.",
        messages=messages,
    )
    return next((b.text for b in response.content if b.type == "text"), "")
```

*Solution.* The reply is never stored. The function should save the text as `assistant_message` and run `messages.append({"role": "assistant", "content": assistant_message})` before returning. As written, the name still reaches Claude Opus 5.6 because the first user entry is resent, but the model's own earlier reply is absent from the request.